`read:compliance_org_data` is the Claude Compliance API scope for the organizations, roles, groups, effective-settings and Security posture endpoints. Those endpoints also accept `read:org_audit`, and a key with neither scope receives a 403 `permission_error`. A Console Admin API key created on the Admin keys page of the Claude Console cannot hold `read:compliance_org_data`. The fix is to create a new Compliance Access Key with the scope selected.

```text
Missing required scopes. Got: ['read:compliance_user_data'] Needed one of: ['read:compliance_org_data', 'read:org_audit']
```